**Which memory failures will my agent actually see as errors? Running Claude Managed Agents in a self-hosted sandbox and trying to plan error handling.**

Just one kind. When a memory store is attached with `access: "read_only"` and the agent calls `write` or `edit` on something under that store's directory, the tool refuses and returns a tool error. No other memory error is delivered to the agent.

The rest surfaces on the worker side. A sync conflict, where the store's version replaces the agent's change, produces a logged warning while the tool call succeeds. Mount failures and background-sync failures are logged by the `EnvironmentWorker` and aren't reported to the session. A `bash` edit in a read-only directory raises no refusal either, and it never syncs. Watch the worker's logs for those cases.